**How to set up an AI center of excellence**

These steps follow the advice in "Scale impact," Step 3 of Anthropic's Enterprise AI Transformation Guide. A center of excellence, as the guide uses the term, is a specialized team dedicated to sustaining and expanding an organization's AI capabilities.

1. **Place the center in the larger plan.** The guide lists dedicated centers of excellence as one of three things needed to get from successful pilots to enterprise-wide transformation. Structured training programs and governance that scales with adoption are the other two.

2. **Define its work.** Give the team three jobs: developing best practices for implementation across functions, which keeps approaches consistent and spreads knowledge; providing technical support and troubleshooting when users hit challenges; and experimenting systematically with new use cases.

3. **Make accountability clear and membership cross-functional.** The guide recommends this structure to prevent siloed thinking.

4. **Staff three kinds of role.** Include technical architects, who understand system integration and data flows. Add domain experts from each major function to turn business needs into AI opportunities. Bring in data scientists to optimize model performance and identify emerging capabilities.

5. **Consider certification on the training side.** Alongside centers of excellence, the guide suggests certification programs that validate competency. It describes credentials at several levels, starting at foundational literacy and rising to advanced practitioner status. Candidates should have to demonstrate proficiency in real-world assessments, since the guide dismisses multiple-choice tests as proving nothing.